The dashboard of a travel-deal monitor shows how often its agent searched the web and how often it retrieved pages. The agent runs on Claude Managed Agents and clearly fetches airline pages, yet the fetch counter never leaves zero. The developer has spent an afternoon looking for a parsing mistake.

Nothing is broken. The numbers come from `server_tool_use` in the `session.usage` event, the snapshot of a session's cumulative usage. It holds two counts: `web_search_requests` and `web_fetch_requests`. The second is informational and is currently always 0, because web fetch is not metered.

A zero in `web_fetch_requests` therefore says nothing about whether the agent fetched any pages. The dashboard can keep its search counter, fed by `web_search_requests`, and should remove the fetch counter or label it as unmetered so that operators don't read it as a sign of failure.